**I ran `/terminal-setup` in Apple Terminal expecting Shift+Enter for newlines. Doesn't it install that everywhere?**

No, the effect of Claude Code's `/terminal-setup` depends on the terminal. The Shift+Enter keybinding for newlines is installed in VS Code, Cursor, Devin Desktop, Alacritty or Zed.

Apple Terminal gets a different change: there the command turns off the audible bell instead of adding the keybinding, which explains what you saw. In iTerm2 it turns on clipboard access so that the `/copy` command works. To have this command install the Shift+Enter newline binding, run it in one of the five apps named above.